`ant auth login`, run after a `workspace_id` edit, is the step that mints a token for a new workspace on an existing profile of the Claude Platform `ant` CLI. Order matters: write the ID first, then sign in under that same named profile.

```bash
ant profile set workspace_id wrkspc_01... --profile other-ws
ant auth login --profile other-ws
```

Because the sign-in names `other-ws` with `--profile`, it also makes `other-ws` the active profile, the one used by commands that name none.